**Credential variables removed from `headersHelper`**

`headersHelper`, the command that prints headers for Claude Code plugin archive downloads (v2.1.238 or later), can run with a trimmed environment. When it is set in a `marketplace.json` entry, or in a project's `.claude/settings.json` or `.claude/settings.local.json`, Claude Code removes every variable whose name looks like a credential, by the same rule it applies to an MCP `headersHelper`. Both `ANTHROPIC_API_KEY` and `MY_REGISTRY_TOKEN` are removed, so have the command read its credential from a file or a credential store. A command set in user settings, a `--settings` file, or managed settings is exempt.